Gustavo manages a retailer's laptops with a device management tool, and that tool already pushes a profile for Claude Desktop. The company is switching to settings that Anthropic hosts and administrators edit in a browser. He wonders whether the old profile can stay.

In a Claude Desktop 3P deployment that uses the Enterprise Admin Console, an MDM profile can remain if it is limited. Before the first user signs in, any Claude Desktop MDM profile on the devices should set only app-behavior keys and `forceLoginOrgUUID`. Gustavo opens the profile and checks each key against that rule. If it sets anything else, the laptops need the separate handling that applies to devices with a managed profile. The choice of inference provider, the service that answers model requests, is something he saves in the console under **Organization settings > Desktop 3P > Connection**.